**Q: A colleague set `max_items = 0` on our `anthropic_beta_vault_credentials` block. Doesn't a limit of zero mean Terraform fetches no credentials at all?**

It means the opposite. In the Anthropic Terraform provider (`anthropics/anthropic`, currently in public beta), the `anthropic_beta_vault_credentials` data source lists the credentials in a vault, and its optional Number argument `max_items` sets the maximum number of items to fetch. When `max_items` is 0, or when it is left unset, all items are fetched. To cap the result, give it a positive number:

```hcl
data "anthropic_beta_vault_credentials" "capped" {
  vault_id  = var.vault_id
  max_items = 10
}
```

That block fetches at most 10 credentials from the vault named by `vault_id`.